Before announcing anything to his sales team, Idris wants proof that the assistant he just invited to their Slack channel is really working. He considers asking it a trivia question, but a correct answer would not show that it had read the channel.

For Claude Tag, which adds Claude to a Slack workspace as a member, the better test takes about five minutes including the invite. After typing `/invite @Claude` in a channel he already works in, Idris tags Claude with a short question about that channel's recent work, such as which accounts the team discussed this week. The check passes on two conditions: Claude has replied in the channel, and the answer draws on something previously posted there. If no reply comes, he asks whoever manages Claude Tag for the channel to turn Claude on for it.